**Q: I came across SandboxAQ in the Claude marketplace and the term "LQM" is new to me. I assumed it was just their branding for a chatbot trained on science papers. Have I got that right?**

That isn't how SandboxAQ's listing in the Claude marketplace describes them. LQM stands for Large Quantitative Model, and the listing says these models "combine physics-based simulation with machine learning to accelerate drug discovery and materials innovation." So the description has two ingredients, simulation grounded in physics and machine learning, and two target fields, drug discovery and materials. The listing also treats LQMs and large language models as separate things: it says LQMs are now accessible through large language models, which is what lets a researcher use them in natural language.